**Availability of desktop extensions**

Desktop extensions are Claude's locally running connections to tools on a user's computer. They are available in exactly two places, Claude Desktop and Claude Code. Claude on the web and Claude on mobile cannot use them. Remote connectors, which link to tools through the web, have no such limit and work across all Claude surfaces once they are connected.